While tidying a shared notebook, Rafael, a junior engineer at a logistics firm, finds two lines near the top that nobody on the team can explain. He is tempted to delete them as leftovers:

```python
import nest_asyncio
nest_asyncio.apply()
```

Those lines match the setup step of the Claude Cookbook's LlamaIndex ReAct agent tutorial, published in March 2024, which builds Claude-backed agents in Python. The tutorial gives its reason in a comment: llama-parse is async-first, and running async code inside a notebook requires nest_asyncio. It runs the import and the `apply()` call at the start of setup, in the same step where the `ANTHROPIC_API_KEY` environment variable is set. If Rafael's notebook follows that tutorial's setup, the two lines are there on purpose and stay at the top.